One object on a slide is the only thing that Priya, a financial analyst, wants changed in a Claude Slides deck. Her workaround has been describing its position in words, because she navigates by keyboard and doesn't know how to point at it.

Comment mode, which she turns on from the "Comment" button in the artifact panel's header, lets her select the target directly. Each press of Tab moves to the next thing that can take a comment. In a deck, the order is the slide first and then each object on it. In a Claude Design design, Tab stops on each artboard. When focus is on the right object, she presses Return (Enter on Windows), and the "Add a comment" box opens with focus already in it, ready for typing. Commenting requires more than view-only access.